**One argument for the review checklist**

*We maintain self-hosted Claude Managed Agents workers in Python, TypeScript and Go. Is there an argument to the item handler that reviewers should insist on in all three?*

Insist on the work item's `secret`. Each item claimed from the work queue carries this per-session credential, and the worker needs it to mount the memory stores attached to the session. When it is missing, any session that has memory stores fails at claim time, so forward it on every call.

| SDK | Handler | Argument |
|---|---|---|
| Python | `handle_item` | `work_secret=work.secret` |
| TypeScript | `handleItem` | `workSecret: work.secret` |
| Go | `worker.HandleItem` | `WorkSecret: item.Secret` |

Reviewers should also check that the value is never logged.